**Event `id` values don't group EFS notifications by change**

The `id` at the top level of a `user_profile.program_status_updated` payload can't tell a platform which events share a cause. On Claude Platform, this webhook event signals that a customer's Enterprise Frontier Safeguards (EFS) status might have changed, and one change may generate several events, each with its own `id`. Filtering out repeated `id` values still leaves those events in place. Each event names the customer's user profile in `data.user_profile_id`, and retrieving that profile shows the current status in `programs.efs` however many events arrived.